A public-radio station's transcript cleaner runs on k3s, and its developer assumes that connecting it to Anthropic means hand-building several resources in the right order. The Claude Console has a guided route for Workload Identity Federation (WIF), which lets pods authenticate to the Claude API with tokens signed by their cluster.

Open the Workload identity page at `platform.claude.com/keys/workload-identity`, click **Connect workload**, and pick the **Kubernetes** tile. The wizard creates three resources: the federation issuer (the cluster's issuer URL and JWKS source), an Anthropic service account, and the federation rule that maps the pod's identity to that account. Afterward, the rule's `fdrl_...` ID goes into the pod's `ANTHROPIC_FEDERATION_RULE_ID` variable.

A developer who prefers scripting can send identical issuer and rule values to the Admin API instead of typing them into the wizard.